**Q: Our team sends Claude Code through an LLM gateway. I signed in with my claude.ai account, so Remote Control should work, right?**

Signing in with claude.ai isn't enough. Remote Control, the feature for continuing a local Claude Code session from claude.ai/code or the mobile app, needs the session to talk to the Anthropic API directly. When `ANTHROPIC_BASE_URL` points at any host other than `api.anthropic.com`, such as your gateway or a proxy, the session fails that requirement even with a claude.ai login. You'll see "Remote Control is only available when using Claude via api.anthropic.com". Sessions on Amazon Bedrock, Google Cloud's Agent Platform, and Microsoft Foundry get the same message, because they don't go straight to the Anthropic API either.